# Worked example: reducing a large Proactive share in Claude Tag

An admin whose organization uses Claude Tag (Claude working in Slack channels) opens `claude.ai/analytics/claude-tag`, picks a period, and sees that Proactive holds the largest share of channel spend.

**Ruling things out.** Her first guess is that colleagues are tagging Claude heavily. That doesn't fit the label, because threads where someone @-mentioned Claude, replied to it or asked it for a reminder are counted as Engaged. Her second guess is a recurring job, but recurring scheduled work has its own category, Scheduled.

**Checking channel membership.** Claude belongs to several busy channels, so she wonders whether reading them is the cost. It isn't. Reading falls under Monitoring, which isn't billed, and it takes nothing from the organization's usage balance whether anyone tags Claude or nobody does.

**Finding the cause.** Proactive means work that Claude picked up or started by itself before anyone addressed it. Each working session begun that way bills to the usage balance under this category.

**Making the change.** She decides that one high-traffic channel doesn't need unprompted work and turns off that channel's **Respond automatically** setting, which stops Claude from starting work on its own there. The setting belongs to the channel, so she makes the same decision separately for each of the others.

**Confirming the result.** An hour later the analytics page looks the same. It refreshes once a day, so nothing from today shows until tomorrow. She also avoids checking on the first of the month, since a new month stays empty until its first complete day.